**Other webhook providers I've used keep retrying for days. Is Anthropic's retry window for organization webhooks similar?**

No, it's far shorter. When a delivery to an organization webhook endpoint (a beta feature on the Claude API) fails, Anthropic tries again a few times over the next few minutes. Once all of those attempts have failed, the event is dropped, and you aren't told about it.

A brief outage of your receiver, such as a bad deploy, is therefore enough to lose events. After any outage, check the underlying resources directly: confirm the endpoint's `state` is still `enabled`, then validate your encryption keys or look at your storage buckets, depending on which events you subscribe to.